A technology reporter wants a number showing how much AI changed the pace of security fixes at a browser maker, and wants to know whether people still made the decisions. Anthropic's cybersecurity solutions page gives both answers for Mozilla. After shipping fixes in March 2026 for vulnerabilities found by Claude Opus 4.6, Mozilla worked with Claude Mythos Preview and shipped an additional 271 fixes in its April release. Anthropic says that figure was more than 20 times Mozilla's monthly average.

On the division of labor, Anthropic describes Mozilla's review process this way: "The model expands what gets reviewed, and humans decide what gets patched." For a comment from Mozilla's side, the reporter can quote Bobby Holley, CTO of Firefox, who said, "Defenders finally have a chance to win, decisively."